**Simplest metric for "is my Claude Code self-hosted orchestrator talking to Anthropic right now?"**

Use `claude_code_self_hosted_orchestrator_connected`. The orchestrator is the optional process that polls for queued sessions and starts runners for them in a Claude Code self-hosted environment, which is in public beta on Team and Enterprise plans. The series reads `1` when the most recent poll succeeded. Any failed poll drops it to `0`, whatever kind of failure occurred, so it reports that polling failed without saying why.

A sample alert fires when the value stays at zero for two minutes; tune the threshold for your fleet:

```yaml
- alert: ClaudeOrchestratorDisconnected
  expr: claude_code_self_hosted_orchestrator_connected == 0
  for: 2m
  labels: {severity: critical}
```